**Q: Zapier MCP isn't reachable. What does the Small Business plugin's build-connector skill fall back to?**

When the Zapier MCP isn't installed or isn't reachable, the skill's `discovery.md` has Claude check Zapier's public app directory with WebFetch:

```
zapier.com/apps/<product-slug>/integrations.md
```

That is the markdown mirror, and the file specifies it over the HTML page. It shows whether the app is listed and what it integrates with. Anthropic's file rates this result as lower-confidence than the MCP path, because it confirms that the app exists on Zapier without confirming which specific trigger or action is available. Claude is told to confirm that detail once the MCP connection is available.